An agent loop written to handle one computer use action per turn needs updating for Claude Sonnet 5.6, since the model can issue multiple actions in one turn through the toolset. The migration also changes the request: the earlier computer use tool comes out, its beta header is removed, and the toolset goes in. That toolset is named `computer_toolset_20260801`.